# The ci-review skill of the Claude Security plugin

The Claude Security plugin for Claude Code has agents examine a codebase for vulnerabilities and, on request, draft fixes as patch files. The scan that the plugin's GitHub Action runs is defined by a skill called ci-review, kept at `plugins/claude-security/skills/ci-review/SKILL.md` in the anthropics/claude-plugins-official repository. Its frontmatter reads:

```yaml
name: ci-review
description: "The scan that the plugin's GitHub Action runs."
disable-model-invocation: true
allowed-tools:
  - Read
  - Glob
  - Grep
```

The skill is written for a job with no person watching. On a pull request it scans the changes; on any other event, such as a schedule or a manual run, it scans the branch that is checked out. In both cases it leaves the report behind for the job's later steps.

With nobody present to answer, the skill tells Claude never to ask a question. The plugin's scan recipes, the step-by-step procedures that the skill follows, open with a fixed start confirmation, and invoking ci-review counts as the user's "Yes" to it. Wherever else a recipe would ask, Claude takes that recipe's "I don't know" default and states which choice it made.

Settings come from a probe file, `.git/claude-security-probe.json`, which the skill reads first. Its `effort` field gives the scan's effort tier, and a `change_scan_effort` of `high` stands for the user typing `--change-scan-effort high`. The file also carries `reports`, `branch_scan`, `pull_request.merge_base`, `fixes_only`, `suggest_patches` and `previous_findings`. When the probe file is absent, the skill stops with a single line: this command is for the Claude Security plugin's GitHub Action, and to scan locally the user types `/claude-security`.